The author of a ski-resort snow-report writer wants to send Claude a deliberately incomplete request from Java and watch how her app copes. Her attempt never leaves the process, because the builder refuses to finish.

That refusal is the default in the Anthropic Java SDK: `build()` throws an `IllegalStateException` whenever a required body parameter or property hasn't been set. The SDK's way around the check is `JsonMissing.of()`, passed to the builder method of the parameter being dropped:

```java
import com.anthropic.core.JsonMissing;
import com.anthropic.models.messages.MessageCreateParams;
import com.anthropic.models.messages.Model;

MessageCreateParams incomplete = MessageCreateParams.builder()
    .model(Model.CLAUDE_OPUS_5_6)
    .maxTokens(1024L)
    .messages(JsonMissing.of())
    .build();
```

Only some required parameters can be forced out like this. With a Messages request, omitting `model` or `maxTokens` makes `create()` and `createStreaming()` throw an exception, and omitting `messages` makes `createStreaming()` throw one as well.